An agronomy app for orchard growers keeps hundreds of pest-control guides in its own database. For each grower's question, the Go backend finds the matching paragraphs and glues them onto the front of the prompt as one long string, with an instruction asking the model to say where each claim came from.

The Claude API has a content block made for this job: `search_result`. It carries text that the developer retrieved, and it supports RAG (retrieval-augmented generation, meaning answers built on fetched passages) with citations. The app still does its own retrieval, then passes each passage as a `search_result` block with a source, a title and the text. In the Anthropic Go SDK the type is `anthropic.SearchResultBlockParam`. With `Citations: anthropic.CitationsConfigParam{Enabled: anthropic.Bool(true)}` set on the block, cited text comes back on the `Citations` field of each response `TextBlock`.